# Worked example: two tokens arrive after a key rotation

An internal service accepts requests from a Claude Code self-hosted environment (public beta, Team and Enterprise plans). It caches Anthropic's verification keys, a standard JSON Web Key Set (JWKS) available without authentication at `https://api.anthropic.com/v1/code/.well-known/jwks.json`. The response carries `Cache-Control: public, max-age=300`, so the service safely refetches every five minutes. Anthropic has just carried out one of its periodic key rotations.

**First request.** The bearer value is a session's `CLAUDE_CODE_SESSION_ACCESS_TOKEN`, and it goes through seven checks in order.

1. It starts with `sk-ant-cc-`, which the service strips.
2. Its `kid`, the header field naming the signing key, is absent from the cache. The service refetches the JWKS once, finds the new key, and confirms the signature. A service pinned to one key would have failed here.
3. `iss` is exactly `ccr`.
4. `aud` contains the service's `ccpool_...` environment ID.
5. `ccr:role` is `session_worker`.
6. `exp` is in the future.
7. `act` identifies the creator, and the service decides what access to grant.

Tokens signed before the rotation continue to pass step 2, since earlier keys remain in the set long enough for that.

**Second request.** Suppose a runner token gets as far as step 5. Its signature is valid, because runner tokens, environment secrets, and work orders share the key set that signs session tokens. Its role is different, so the service rejects it.

Little of this needs custom code, as the checks line up with standard JWT libraries. Python has `PyJWT` with its built-in JWKS client. In Node.js, `jose` fetches and caches the JWKS and selects the key by `kid`:

```typescript
import { createRemoteJWKSet } from "jose";

const JWKS = createRemoteJWKSet(
  new URL("https://api.anthropic.com/v1/code/.well-known/jwks.json")
);
```